`prefix_diff.py` leaves the thinking blocks themselves out of its content comparison when it diffs consecutive Claude API requests, matching what the API ignores on preserved-thinking models such as Claude Fable 5.1 and Opus 5.5+. It also skips smaller cases listed in the script's header, for example a tool field left at its default or one turn split into several messages. Thinking blocks are still watched separately: the `CHAIN-BREAK` line reports replayed blocks that were reordered or removed from the middle of their sequence.